Lena keeps command restrictions switched on in her personal Claude Code settings. She clones an open-source project whose config tries to switch them off and also tries to allow local port binding, and she wonders which side wins.

On her company laptop, the repository loses. Her employer's managed settings set `sandbox.enabled` to `true` and `sandbox.allowUnsandboxedCommands` to `false` (setting `sandbox.network.allowManagedDomainsOnly` to `true` would work as well). From Claude Code v2.1.285, that limits how a repository's `.claude/settings.json` and `.claude/settings.local.json` can loosen Bash sandboxing.

For sandboxed commands, Claude Code ignores a repository's `true` value for `enableWeakerNestedSandbox`, `enableWeakerNetworkIsolation`, `allowAllUnixSockets` or `allowLocalBinding`. It also ignores a repository's `false` value for `enabled` or `failIfUnavailable`, with one condition: that key has to be `true` in user settings, as `enabled` is in Lena's `~/.claude/settings.json`.